Imagine an app on the Claude Messages API whose Claude Sonnet 5 executor starts out advised by `claude-opus-5-6` and later by `claude-opus-4-8`. Early guidance arrives encrypted as `advisor_redacted_result`, and later guidance arrives readable as `advisor_result`, so the code must cope with either `content.type`. If thinking blocks are present in that conversation, take care first, since the request's `tools` array is being edited. Both concerns follow from switching the `model` of the beta advisor tool partway through.